`settings.model` names the model that Claude uses in a Slack channel set up for Claude Tag. The value is either a model identifier or the name of a model line. The nearest settings level that sets it decides, and when no level sets it, Claude uses the product's default model. The `anthropic_beta_claude_tag_slack_channel` data source in the Anthropic Terraform provider (public beta) returns it as a read-only string.

```hcl
output "model" {
  value = data.anthropic_beta_claude_tag_slack_channel.example.settings.model
}
```